A consultant copies a working spreadsheet-import agent into a client's Claude API organization. The model is the same, `claude-opus-5-6`, and the code is unchanged, yet requests now return a 400 error. The client's organization has HIPAA readiness enabled.

The agent uses async tools on the Messages API to keep responding during long imports, and that feature isn't available to an organization with this setting, even on a supported model. A request gets the 400 error if it contains any of these:

- the wait tool, `{ "type": "wait_20261101", "name": "wait" }`, which lets Claude pause for a result
- a running result, a `tool_result` block with `status: "running"`
- a late result, any result sent for a call after its first one

For this organization, the consultant removes the wait tool and answers each import call once, with an ordinary `tool_result` sent when the import has finished.